**I've read that web pages can hijack AI agents. I figured Claude's safety checks rule that out. True?**

Not entirely. The attack is called prompt injection: instructions hidden in a webpage try to redirect Claude. Any AI agent that acts in a browser can be targeted this way, including Claude in the Claude Desktop built-in browser.

The browser's safeguards include first-time site approvals in Manual, automated safety checks before most actions in Auto, and blocks on some high-risk sites. They reduce the risk of prompt injection but can't remove it. Begin with sites you trust, stay close to tasks that have real consequences, and stop the task if something looks off.